**`--no-browser` for `claude mcp login`**

The `--no-browser` flag modifies the Claude Code command `claude mcp login <name>`, which runs the OAuth flow for a configured Model Context Protocol (MCP) server. With the flag, the command prints the authorization URL and doesn't open a browser, which is the form to use over SSH.

```
claude mcp login sentry --no-browser
```

If the server is an HTTP or SSE server, the user then pastes the redirect URL back at the prompt.